**Tighter subgroups or extra headroom: choosing a multi-group rule in Claude Enterprise**

Some Claude Enterprise organizations start everyone in a large group at a cautious baseline and let particular teams spend more. That design needs the larger amount to win, so it calls for "Higher group limit." Others give the large group a broad limit and hold certain subgroups to smaller budgets, which needs "Lower group limit." Both apply to members who are in multiple groups with spend limits and have no individual limit, and both are chosen in the Multi-group spend limit setting.